Vaults in Claude Managed Agents added the `injection_location` setting on June 30, 2026, for credentials of the environment variable kind. The setting governed where a credential's value was substituted at egress, the point where an agent's request goes out. Three placements were possible: the headers of the outbound request, the body of that request, or both of them.